`ANTHROPIC_BASE_URL`, `ANTHROPIC_API_KEY`, and `ANTHROPIC_AUTH_TOKEN` must be unset in the terminal where you run Compose commands for a self-hosted Claude Managed Agents upgrade. If they stay set, Docker Compose passes their values to your server, and the server uses them for model calls. Clear all three while setting up that terminal:

```bash
unset ANTHROPIC_BASE_URL ANTHROPIC_API_KEY ANTHROPIC_AUTH_TOKEN
```